Under preserved thinking, editing earlier turns of a conversation invalidates thinking blocks. This matters to anyone building with Claude Fable 5.2 (`claude-fable-5-2`) on Claude Platform, since this model always uses adaptive thinking, the mode in which it decides how much to think, and that mode can't be disabled. Code that alters the conversation history between requests has to account for the invalidation.